In a phone-repair shop's chat assistant, diagnosis comes first. Once the fault is known, the developer wants to remove the diagnostic functions and give Claude parts-ordering functions without starting a new chat. The assistant is planned for Claude Mythos 5.2 on Amazon Bedrock.

Swapping tools partway through a conversation is what Claude Platform calls mid-conversation tool changes. Anthropic's docs list neither Claude Mythos 5.2 nor Claude Fable 5.2 on Amazon Bedrock for it, so the design shouldn't depend on it. A different approach is to supply both groups of tools from the first message.

Fallback credit has the same status. The docs list neither model for it on Bedrock, so the shop's plans shouldn't assume it. Bedrock serves both models on the `bedrock-runtime` endpoint only, and general Bedrock availability doesn't settle what they support.